**Claude Science plugin spend in restricted organizations**

The Claude Science plugin is accounted for differently in organizations with restrictions such as HIPAA or customer-managed encryption keys. There, using the plugin in Claude counts as Chat or Cowork spend. The general rule, under which the rest of a reply becomes Claude Science spend once Claude uses a plugin tool or skill, doesn't apply to these organizations.